A ticketing integration at a car rental company opens the same generic ticket for every security sign-off event from the company's Claude organization. The team wants routine re-saves closed quietly and removals sent to a person.

The `action` field makes that routing possible. It appears on `org_security_control_attestation_updated` activities in the Compliance API's Activity Feed, which track attestations, the values saved for controls on the Security posture page. Five values are documented:

| `action` | What happened |
| --- | --- |
| `attested` | Recorded for a control that had none |
| `changed` | Saved again with another value |
| `renewed` | Saved again with the same value |
| `cleared` | Cleared by a person |
| `lapsed` | Ended automatically, not by a person |

The integration can auto-close `renewed` and escalate `cleared` and `lapsed`. Any other value should pass through. One caution on `changed`: on or before October 23, 2026 (UTC), it can also record a same-value save.